A file such as `screenshots/issue-87/counter-test-d4e5f6.png` shows how the Canopy agent's captures are stored: the folder carries the issue number, the hyphenated kebab-case part describes the content, and the trailing characters are a short hash that keeps the name unique. That hash can be produced with this command or a similar one:

```bash
$(date +%s | tail -c 7)
```

Organizing images per issue under `screenshots/issue-$ISSUE_NUMBER/` in this way is the convention laid down by the Canopy build plan in Anthropic's archived riv2025-long-horizon-coding-agent-demo repository.